**One result per call per message (async tools, Claude Messages API)**

Async tools let a call first answered as `running` receive late results afterward, but each message carries only one result for each call. Several late outputs for a call are joined into one `tool_result` block that takes the `status` of the newest, with a line break between text outputs. A late output must not be joined to the call's first running result.

```json
{
  "type": "tool_result",
  "tool_use_id": "toolu_01",
  "content": "Job 12: FAILED test_login\nJob 12: 120 of 228 tests done so far.",
  "status": "running"
}
```